No scope selection is involved when an admin connects Drive, Calendar, or Gmail to Claude Tag by signing in with a Google account, which should be a dedicated one. The connect form just shows which Google hosts are reachable. The path starts at **Organization settings > Claude Tag > Claude's connectors**, where the admin clicks **Add** and picks **Google Drive**, **Google Calendar**, or **Gmail**. Approving Google's consent screen saves the credential, and that screen follows a click on **Sign in with Google Drive**, **Sign in with Google Calendar**, or **Sign in with Gmail**.